**How to get started with the Endor Labs Agent Kit in Claude Code**

The Endor Labs Agent Kit, listed in the Claude plugin marketplace as "ai-plugins" (Endor Labs AI Plugins), supplies Endor Labs workflow agents and setup for Claude Code. Once the plugin is installed, you work with it through plain-language prompts. The steps below use the example prompts from its marketplace listing.

1. **Install and configure the CLI.** The Endor Labs command-line tool is called `endorctl`. Prompt:

   ```
   set up endorctl
   ```

2. **Get started with your credentials.** Prompt:

   ```
   install and authenticate with Endor Labs
   ```

3. **Change the active namespace when you need a different one.** In this prompt, `my-company.my-project` is only an example, so substitute your own Endor Labs namespace:

   ```
   switch to namespace my-company.my-project
   ```

4. **Run a security scan on your codebase.** Prompt:

   ```
   scan this project for vulnerabilities
   ```

Onboarding is carried out by the plugin's setup skill, which walks through the whole flow. It checks whether `endorctl` is already installed and downloads it automatically if it is missing. The skill also collects your Endor Labs namespace, authenticates, and runs security scans. Have your namespace at hand before you begin, since collecting it is one of the stages.